The `disabled` type of the Messages API `thinking` parameter turns thinking off on three models where it is on by default: Claude Haiku 5.5 (`claude-haiku-5-5`), Claude Opus 5 (`claude-opus-5`), and Claude Sonnet 5 (`claude-sonnet-5`).

```json
{"thinking": {"type": "disabled"}}
```

For Claude Haiku 5.5 and Claude Opus 5, send it with the effort level, set in `output_config`, at `high` or below. That means `low`, `medium`, or `high`.